# How to set type in an MCP App with Claude's typography tokens

An MCP App is an interactive interface displayed in a Claude conversation. Its host client provides typography tokens as CSS custom properties for font family, weight, size, and line height.

**Step 1: Pick a family.** `font-sans` is `"Anthropic Sans, sans-serif"` and `font-mono` is `"ui-monospace, monospace"`. Inside Claude, the host provides Anthropic Sans at runtime. For local development, download and install the fonts.

**Step 2: Pick text sizes.** Use `font-text-xs-size` (12px), `font-text-sm-size` (14px), `font-text-md-size` (16px), or `font-text-lg-size` (20px). The matching line-height tokens, such as `font-text-md-line-height`, are 1.4 for xs, sm, and md, and 1.25 for lg.

**Step 3: Pick a heading size.** Headings use `font-heading-<size>-size` and `font-heading-<size>-line-height`:

| Size | Font size | Line height |
| :- | :- | :- |
| xs | 12px | 1.4 |
| sm | 14px | 1.4 |
| md | 16px | 1.4 |
| lg | 20px | 1.25 |
| xl | 24px | 1.25 |
| 2xl | 28px | 1.1 |
| 3xl | 36px | 1 |

**Step 4: Pick weights.** Four exist: `font-weight-normal` (400), `font-weight-medium` (500), `font-weight-semibold` (600), and `font-weight-bold` (700).

**Step 5: Limit the set.** Stick to three size levels (heading, body, caption) and two weights (regular and emphasized):

```css
.heading {
  font-size: var(--font-heading-lg-size);
  line-height: var(--font-heading-lg-line-height);
  font-weight: var(--font-weight-semibold);
}
.body {
  font-family: var(--font-sans);
  font-size: var(--font-text-md-size);
  line-height: var(--font-text-md-line-height);
  font-weight: var(--font-weight-normal);
}
.caption {
  font-size: var(--font-text-xs-size);
  line-height: var(--font-text-xs-line-height);
}
```